# How to confirm that a Claude Code session has cross-session messaging

Cross-session messaging lets Claude deliver text from one of your Claude Code sessions to another. A session that meets the requirements has it on with nothing to enable. These steps confirm it.

1. **Type `/list-agents` in the session.** `/peers` is the same command. If Claude Code recognizes it, messaging is on, so skip to step 4. If it doesn't, the session has no cross-session messaging.

2. **Check the version.**

   ```bash
   claude --version
   ```

   The feature runs on macOS, Windows and Linux, including Linux inside WSL 2. You need v2.1.224 or later on macOS, Linux and WSL 2. Native Windows needs v2.1.234 or later.

3. **Account for the provider.** Messaging between sessions on one machine works on every provider. On Amazon Bedrock, Claude Platform on AWS, Google Cloud's Agent Platform and Microsoft Foundry, it takes v2.1.248 or later. The same minimum applies to a session that runs with feature-flag fetching off.

4. **Look at the inbox.** Run `/status` and find the `Peer address` row. It gives the address of the session's own inbox, where other sessions on the machine deliver messages. When Claude Code couldn't set up an inbox, the row reads `unavailable` and gives the reason.

5. **Look for a narrower block if a send still didn't arrive.** A permission deny rule may have removed `SendMessage` and `ListAgents`, the tools that Claude sends and lists with. The receiving session's inbound controls may also have held or dropped the message.